Staying ahead while its cloud cost management platform scaled was the reason Anthropic's case study gives for one FinOps company's habit of moving to Anthropic's newest and most advanced models. The company, Pelanor, had originally selected Claude on the strength of Claude 3 Opus in its own evaluation, and among the later releases it went on to adopt was Claude 4 Opus.